**Self-Test: Errors and Identifiers in Go Tool Use**

These questions cover two beta features of the Anthropic Go SDK: the tool runner (`BetaToolRunner`), which runs your tool handlers in an automatic loop, and the advisor tool. Answers follow each question.

**1. A handler checks approval before sending an email and returns `fmt.Errorf("denied by the user: %s", input.To)`. What does Claude receive?**
A `tool_result` with `is_error: true`. The email is not sent, since the handler exited before the work.

**2. What accompanies that error in the return statement?**
An empty `anthropic.BetaToolResultBlockParamContentUnion{}`. Handlers return `(anthropic.BetaToolResultBlockParamContentUnion, error)`, and a failed `sendEmail` call returns the same empty value with its own error.

**3. Write the success return.**

```go
return anthropic.BetaToolResultBlockParamContentUnion{
    OfText: &anthropic.BetaTextBlockParam{Text: "sent to " + input.To},
}, nil
```

**4. What does each tag do in this input type?**

```go
type SendEmailInput struct {
    To string `json:"to" jsonschema:"required"`
}
```

The first names the field `to`. The second marks it required in the schema that `toolrunner.NewBetaToolFromJSONSchema` generates.

**5. A request that declares the advisor tool comes back with status 400. Which relationship should you check?**
The one between the two models. The advisor has to be >= the executor, meaning the request's top-level model, and a pair that breaks this rule is rejected with a 400.

**6. Which advisor identifiers have underscores in the date?**
Only the beta constant, `anthropic.AnthropicBetaAdvisorTool2026_03_01`. The union field `OfAdvisorTool20260301` and the struct `anthropic.BetaAdvisorTool20260301Param` write it as `20260301`.